Six tools are available to an agent running in a container from the claude-quickstarts Cloudflare Containers demo: `bash`, `read`, `write`, `edit`, `glob` and `grep`. One process inside the container provides them. The same process heartbeats the work-item lease while the session runs and shuts down once the session has been idle for 60s. That process is the `ant` CLI, started as the container's entrypoint:

```
ENTRYPOINT ant beta:worker run
```